`ArchiveSession` and `DeleteSession` are two distinct IAM actions for Claude Managed Agents sessions on Claude Platform on AWS. They belong to this set of `aws-external-anthropic` actions:

| Action | Route |
| --- | --- |
| `CreateSession` | `POST /v1/sessions` |
| `ListSessions` | `GET /v1/sessions` |
| `GetSession` | `GET /v1/sessions/{id}` |
| `UpdateSession` | `POST /v1/sessions/{id}` |
| `ArchiveSession` | `POST /v1/sessions/{id}/archive` |
| `DeleteSession` | `DELETE /v1/sessions/{id}` |

CloudTrail records all six as Data events.